**Q: Checking before I build: the Docker image for the riv2025-long-horizon-coding-agent-demo has to be ARM64, correct?**

Correct. The CLAUDE.md of this archived re:Invent 2025 demo says Docker images for Bedrock AgentCore must be ARM64 because AgentCore runs on Graviton. Its instruction is to always build with `--platform linux/arm64`. The demo's build and push commands look like this:

```bash
docker build --platform linux/arm64 -t <ECR_URI>:latest .
docker push <ECR_URI>:latest
```

Here `<ECR_URI>` is the address of the demo's ECR image repository, which `make show-config` displays. The platform flag belongs on every build of the image, including rebuilds after a change to the code or the prompts.